**Your computer's entry is grayed out**

On a managed device, you may open the environment selector in Claude Desktop's Code tab and find that your own computer's entry appears gray. Check its tooltip: if it reads **Disabled by your organization**, an administrator has switched local sessions off. Windows users can see the same gray treatment on the WSL entry, which runs sessions inside a WSL 2 distribution; whether WSL is available on managed devices is controlled separately from local sessions.